The workflow file `.github/workflows/ant-apply.yml` syncs Claude API resources on `ubuntu-latest` for every push to `main`. Its five steps check out `main`, install `ant` CLI 2.24.0, fetch the GitHub OIDC token, run `ant apply --yes .`, and commit the lockfile `claude-lock.json`. A pull request plan is not part of it. The install step extracts the `linux_amd64` release tarball to `/usr/local/bin`:

```bash
VERSION=2.24.0
curl -fsSL "https://github.com/anthropics/anthropic-cli/releases/download/v${VERSION}/ant_${VERSION}_linux_amd64.tar.gz" \
  | sudo tar -xz -C /usr/local/bin ant
```